`capabilities.thinking.types.disabled` and `capabilities.server_tools` were added to the Claude Models API a day apart. The first arrived on October 5, 2026, and reported whether a model accepts `thinking: {type: "disabled"}`, the setting that turns thinking off. The second arrived on October 6, 2026, and reported whether a model accepts the web search and code execution tools. Both appeared in the responses of `GET /v1/models` and `GET /v1/models/{model_id}`.